Claude for Manufacturing's customer-inquiry-intake skill has a specific rule for a request for quotation (RFQ) that arrives as a PDF drawing package with "can you do this?" in the email body. The skill says the commercial terms are often in the email while the technical content is in the attachments. For that reason it treats the message itself as material to extract from: "The email body is an input, not a covering note."